Users of Darnell's writing assistant complain that the screen stays blank too long before words appear. He has been wrapping stopwatch code around his streaming calls to measure the wait.

OpenTelemetry spans from the Claude API and the Anthropic SDK already record it. On the `anthropic.messages.create` span, which represents one Messages request, `gen_ai.response.time_to_first_chunk` is a `double` giving the seconds to the stream's first `content_block_delta` event. It appears only on a streaming response's spans, and only if the stream has such an event.

To pick out streamed calls, Darnell filters on `gen_ai.request.stream`, which is `true` when the request sets `stream: true`. Otherwise the attribute is absent, so a query for `false` finds nothing. To list non-streamed calls, he looks for spans that lack the attribute.